At a help-desk kiosk, a user asks about a $47 lunch and then follows up with "What about $90?". The developer has been gluing earlier messages onto each new prompt so the agent keeps context. With the Claude Agent SDK for Python, an in-memory session removes that work. He keeps one `ClaudeSDKClient` context open, consumes the first turn's stream, and calls `.query()` again on the same client. No history is re-sent.

```python
from claude_agent_sdk import ClaudeSDKClient

async def multiturn(options):
    async with ClaudeSDKClient(options=options) as client:
        await client.query("Lunch with Acme, $47")
        async for _ in client.receive_response():
            pass  # consume the stream
        await client.query("What about $90?")
        turn2 = [m async for m in client.receive_response()]
        return turn2[-1].result
```

`options` is a `ClaudeAgentOptions` object. The limit is durability: the conversation dies when the process does. Surviving a restart requires a disk-backed session with `resume=session_id`.